**My own code fills in the download details when Claude's browser fetches a file. Surely those values are trusted, unlike page content?**

Treat them as untrusted too. In the browser use tool (`browser_toolset_20260801`), download events are reported in the `state_changes` field of the `browser_state` block, and a download entry's `url`, `path`, and `error` all render into text that Claude reads. That puts them in the same category as tab titles and tab URLs, even though your executor is what writes them into the block.

As for formatting, the Claude API quotes and escapes these three values as it does tab titles, where it escapes double quotes and backslashes. This differs from a tab's `url` in `tabs`, which the API renders verbatim.